**Last night one call in our Claude agent hung, and the elapsed-time note in the prompt did nothing. Did we word it badly?**

The wording wasn't the problem. Elapsed time shown to the model is a signal, as are a last-call message and a task budget: a count Claude can see and pace itself to, with nothing enforcing it. A signal alone doesn't hold when a call stalls. That case needs a stop, enforced from outside the model, such as a task timeout in your code. Don't drop the note when you add the timeout, though, because a stop alone ends the task with no answer. The two work best combined: the signal lets Claude finish in time, and the stop catches the runs that stall.